**Once my agent marks a ticket complete, that ticket's data drops out of the context, doesn't it?**

Without compaction, it stays. The baseline run in the Claude Cookbook's November 24, 2025 compaction recipe uses the Anthropic Python SDK and `claude-sonnet-4-6` with compaction left off. The queue holds 5 tickets and each one requires 7 tool calls, so Claude makes 35 or more tool calls in total. Results from every step, including classifications, knowledge base searches and drafted responses, accumulate in the conversation history. By ticket #5, the context includes complete details from all 4 previous tickets, even though `mark_complete` has finalized them. Context compaction through `compaction_control` changes this by replacing the history with a summary once a token threshold is exceeded.